**Q: My understanding is that I have to sign the CLA again on each pull request I send to anthropics/claude-for-legal. Correct?**

No, you sign it only once. The contributing guide for Claude for Legal explains that the first time you open a pull request in anthropics/claude-for-legal, the CLA Assistant bot posts a comment with a link to the CLA (the file CLA.md in the repository) and asks you to confirm. You reply with this exact text:

```
I have read the CLA Document and I hereby sign the CLA
```

After that reply the check passes, and later pull requests don't require you to repeat the step.